The Bain & Company and Anthropic partnership, announced on August 25, 2026, named three areas for joint client work. The firms said they would work together on client engagements spanning AI strategy, technology modernization, and AI-enabled operations. These engagements fall under the partnership's broader aim of helping enterprises move from AI experiments to deployments that produce measurable business results.